Someone reading through an agent's MCP settings in Claude Managed Agents will find a server name and a URL, and no token, key or password. That omission is by design, because connection details and secrets are kept in separate places. The secrets live in a vault, a store of credentials for MCP server URLs, and each session names the vaults it uses. With the beta Managed Agents calls of the Claude PHP SDK, the server goes into `mcpServers` on `$client->beta->agents->create()`, and the vault's ID goes into `vaultIDs` on `$client->beta->sessions->create()`.